**The frontend-design skill definition**

The frontend-design skill has its full definition in the `anthropics/claude-code` repository on GitHub, at this path:

```text
plugins/frontend-design/skills/frontend-design/SKILL.md
```

Developers can refer to it in addition to Anthropic's sample `<frontend_aesthetics>` snippet, a system prompt block that encourages distinctive frontend design from Claude models such as Claude Opus 4.5 and Claude Opus 4.6.